**Worked example: two preserved-thinking audits with different endings**

Two teams audit harnesses that call Claude Fable 5.2 on the Claude API. With preserved thinking, that model's `thinking` blocks stay valid only while the system prompt, tools and earlier messages return unchanged. Each team replays a slice of captured conversations and records a baseline: the share of conversations with a break (invalidated thinking), how first-break turns are distributed, and how much of the slice replayed thinking.

**Team A** sees no dropped blocks. It checks coverage and finds that thinking was replayed on most turns. Both conditions are met, so its report states plainly that no changes are recommended.

**Team B** finds two causes. One is a per-turn reminder that is injected and later stripped. The other is keep-tail compaction, where recent turns are kept verbatim behind a summary.

The reminder fix could affect behavior, and the team has no eval, so it builds a minimal one. It freezes between 20 and 30 real captured conversations and writes a short rubric, the cheapest judgment for its workload; golden outputs or an automated checker would also qualify. A runner replays one configuration and reports pass rate alongside break share.

Compaction is different. Team B cannot use the `compact-2026-09-04` beta, and without it keep-tail and background compaction lack a natural append-only form. The team therefore measures the cost, chooses `"drop_block"` for `prefix_mismatch_behavior`, sets it explicitly as its last change, and files the cause as measured and decided with the setting and cost attached. In CI it replays one multi-turn capture per traffic class under `"error"`, so that a newly introduced edit to earlier turns fails the build.